`OTEL_EXPORTER_OTLP_CLIENT_KEY` and `OTEL_EXPORTER_OTLP_CLIENT_CERTIFICATE` configure the mTLS (mutual TLS) client identity when Claude Code's OTLP exporter runs over `grpc`. Per-signal variants, such as `OTEL_EXPORTER_OTLP_METRICS_CLIENT_KEY`, let each signal use a different certificate. `OTEL_EXPORTER_OTLP_CERTIFICATE` trusts the collector's certificate authority. Claude Code ignores all of these for a session that exports to the Enterprise Admin Console's collector.

```bash
export OTEL_EXPORTER_OTLP_PROTOCOL=grpc
export OTEL_EXPORTER_OTLP_CLIENT_KEY=<path>
export OTEL_EXPORTER_OTLP_CLIENT_CERTIFICATE=<path>
export OTEL_EXPORTER_OTLP_CERTIFICATE=<path>
```